Service should stay down a little longer even after a fresh tunnel has been provisioned following a suspected compromise. What remains is to go through the MCP server, cloudflared and proxy logs for the time span in which the compromise may have occurred. This log review precedes bringing the new tunnel online in the breach procedure for MCP tunnels on Claude Platform, which are in research preview.